**Hi! I run a Claude Enterprise MCP tunnel on several Docker Compose hosts with our own server certificate. I fixed the domain on the first host. Can the extra hosts wait until next week?**

Waiting will cost you failed calls. An added host (one you added to the install beyond the first host) that has a wrong domain or ID in its `.env` keeps taking calls, and it fails them.

Correct `.env` on each added host that has a wrong value. The variables are `TUNNEL_DOMAIN` and `TUNNEL_ID`. If the tunnel ID is new, also store a connect token for the correct tunnel on that host, in `data/connect-token`. Then apply the change on those hosts. With a research preview tunnel in claude.ai, this guidance applies only from release 3.0.0.